A firm adapting Claude to its own practice has three needs to cover: access to matter data, repeatable handling of particular legal tasks, and a way to package everything for one practice area. Anthropic's legal industry guide answers each need with a building block. Data access comes from connectors, repeatable task handling comes from skills, and packaging comes from plugins, which combine skills, connectors and subagents (narrowly scoped helper agents) in something a team can install.